A contractor named Bogdan has added the same option to four methods of the Anthropic SDK for Python. The simplest plan he can think of is to create a fresh test file dedicated to the feature and check all four methods there from scratch.

The CLAUDE.md guide in the anthropics/anthropic-sdk-python repository asks for something else, under the heading "One test per method, not a new file." When a change adds the same support to several methods, the contributor extends one existing test per method. The guide says not to add a new file that re-tests everything.

For Bogdan, that means finding an existing test for each of the four methods and extending it to check the new option. His pull request then contains four edited tests and no extra test file for the feature.